**Litera in the Claude marketplace: an overview**

Litera is a listing in the Claude marketplace, found at claude.com/marketplace/plugins/litera. It covers two kinds of legal work inside Claude. One is comparing documents with what the listing calls a legal-grade redline, a redline being a marked-up view of what changed between versions. The other is searching a firm's clients, matters, relationships, finances, and experience.

Litera describes its aim as bringing document comparison and the firm's own knowledge into Claude together. A lawyer can then negotiate from an exact redline and answer questions about clients, matters, and finances without switching to another tool.

The comparison side rests on Litera's comparison engine. According to the listing, the engine is rules-based and has been refined over 30 years of legal comparison. Litera claims that it detects every change in text, tables, headers, footnotes, and more, so its stated coverage goes beyond the body paragraphs of a document.

The knowledge side includes a feature named Firm AI Search, which is powered by Litera Foundation. The listing presents it as the way to find the experience behind the next matter. A user asks a question in plain language about clients, matters, people, packets, or content across the firm, and the results come back in a table that the user can review. Firm AI Search is not available to every Litera customer by default: it requires the matching Litera Foundation product.